**We ship two products, one on the Claude Agent SDK and one calling the Messages API directly. Do both need rework for Claude Fable 5.2's thinking-block rules?**

Only the second. Claude Fable 5.2's prefix check returns a 400 error when a `thinking` block comes back after the `system` prompt, `tools` or messages before it have changed. Where the Claude Agent SDK manages the history, nothing changes for you, and the same holds for Claude Code, claude.ai and Claude Managed Agents.

The product that builds its own `messages` array has three jobs:

- Add to the history only by appending.
- Freeze `system` and `tools` for the session.
- Test for prefix check failures against `claude-fable-5-2` before production traffic moves over.